The Video SDK Flutter troubleshooting notes of the Zoom plugin, a partner-built Claude plugin in Anthropic's knowledge-work-plugins repository, list two indicators of age drift between docs and packages. Some Zoom docs mention package versions and setup patterns that may lag current wrappers. The API reference is also very large and highly version-sensitive in its helpers, enums and errors. As the response, the notes recommend pinning tested versions and maintaining an internal compatibility matrix.